Lucía is a QA tester with a few minutes and a fresh build of a Linux app for virtual property tours, which runs on Zoom video. She wants a handful of fast tests that show whether the basics work.

The "Quick Probes" in the Zoom plugin's Video SDK Linux preflight runbook, found in Anthropic's knowledge-work-plugins repository, give her three:

1. Token issuance and the join flow succeed once end-to-end.
2. Audio/video publish-subscribe operations complete with the expected callbacks.
3. Leave/rejoin works without leaked listener or stream state.

Lucía has the backend issue a session token and joins a Video SDK session a single time. Next she publishes and subscribes to audio and video, watching for the expected callbacks. Finally she leaves, rejoins and looks for listeners or stream state left over from the first visit. The runbook is meant for use before deep debugging.